# Annotated listing: a seed-packet calculator in Ruby

This script uses the tool runner in Anthropic's Ruby SDK, a beta helper that executes tools when Claude calls them and returns the results to Claude. The model is Claude Opus 5.6.

```ruby
require "anthropic"

client = Anthropic::Client.new

class CountSeedsInput < Anthropic::BaseModel
  required :rows, Integer, doc: "Number of garden rows"
  required :per_row, Integer, doc: "Seeds planted in each row"
  optional :season, Anthropic::InputSchema::EnumOf["spring", "autumn"],
           doc: "Planting season"
end

class CountSeeds < Anthropic::BaseTool
  doc "Count the seeds needed for a garden bed"
  input_schema CountSeedsInput

  def call(input)
    (input.rows * input.per_row).to_s
  end
end

runner = client.beta.messages.tool_runner(
  model: Anthropic::Model::CLAUDE_OPUS_5_6,
  max_tokens: 1024,
  tools: [CountSeeds.new],
  messages: [{role: "user", content: "How many seeds for 6 rows of 14?"}]
)

runner.each_message do |message|
  message.content.each do |block|
    puts block.text if block.is_a?(Anthropic::Beta::BetaTextBlock)
  end
end
```

**Setup.** `require "anthropic"` loads the SDK, and `Anthropic::Client.new` builds the client.

**`CountSeedsInput`.** Every field line gives a symbol, a type and a `doc:` string. The two `required` fields are mandatory, while `season` is `optional` and may be left out. Its `EnumOf` type limits the value to the two listed strings.

**`CountSeeds`.** A tool subclasses `Anthropic::BaseTool`. Its `doc` call supplies the tool description, `input_schema` points at the input class, and `call` holds the logic. No JSON schema appears in the file, because the SDK produces it from these declarations.

**`input`.** Ruby passes an object with one accessor per field, so the code reads `input.rows`. The product is a number, and numeric results must be encoded as strings, hence `.to_s`.

**The runner.** `tools:` receives instances (`CountSeeds.new`). `each_message` yields each message from Claude, and the `is_a?` check prints only the text blocks.